**Q: With other software I've managed, a billing change waits for the next renewal date. If I move our Claude Team plan from monthly to yearly today, does it kick in when the current month runs out?**

It doesn't wait for the month to end. Once an Owner or Primary Owner clicks "Confirm subscription" to switch a Claude Team plan from monthly to annual billing, the new annual Team plan starts immediately. If you confirm partway through a monthly billing period, the annual plan begins at that point, and you are credited for any unused time on the previous monthly plan.